**tres-recon-gaps dashboard: no API calls in the browser**

The HTML dashboard produced by the tres-recon-gaps skill, part of the TRES Finance plugin for Claude Code, makes no HTTP requests. It is a pure display interface. Every mutation, meaning every change to data, is executed by Claude, and only after the user copies a prompt from the dashboard and pastes it into the chat. Claude already has an authenticated MCP (Model Context Protocol) session, so the browser needs no credentials.